Plan mode in Claude Code, started with `claude --permission-mode plan`, has Claude read files, run commands to explore, and propose a plan before starting the work. For complex tasks it pairs with cloud sessions: plan locally, then execute in the cloud. Once the plan satisfies you, save it to the repo, commit, and push so the cloud VM can clone it. Then start a cloud session for autonomous execution:

```bash
claude --cloud "Execute the migration plan in docs/migration-plan.md"
```